The owner of an internal ticketing integration wants to know whether colleagues use it through Claude mainly to look things up or to change records. The answer decides which tools his team improves next quarter.

The beta Get Connector Usage endpoint, `GET /v1/organizations/analytics/connectors`, sorts connector tool calls by their trusted read-only annotation. Every call recorded on a classified surface lands in exactly one of three fields:

- `read_call_count`: the annotation marked the call read-only.
- `write_call_count`: the annotation marked it not read-only.
- `unclassified_call_count`: the call had no trusted annotation.

Together the three sum to the day's classified calls, so he can compute shares from their total. They count calls and not distinct users, so a single busy colleague can account for many of them. The fields are null when the split is not enabled for the organization or the day predates 2026-05-29. He needs a Claude Enterprise plan and the `read:analytics` scope.